**Client ID and redirect URI: replaced in every sample**

The client ID and redirect URI are values specific to a developer's OAuth app. All Linked billing samples, whether SDK, CLI, cURL or calls to `auth.claude.com`, need the app's own pair swapped in for the example values. A developer finds both on the app's page in the Claude Console. Linked billing is the Claude API beta that bills requests to a customer's Claude organization.